**The 2000 ceiling on skipping rows, and where each SOQL clause goes**

A maximum of 2000 applies to `OFFSET` in a Salesforce SOQL query, and Anthropic's claude-tag-plugins salesforce plugin advises against using it for deep paging. That clause comes near the end of a statement, after `LIMIT` and before `FOR {VIEW | REFERENCE | UPDATE}`. Ahead of them, in sequence, stand `SELECT`, `FROM`, `USING SCOPE`, `WHERE`, `WITH SECURITY_ENFORCED`, `GROUP BY` with an optional `HAVING`, and `ORDER BY`, which accepts `ASC` or `DESC` and `NULLS FIRST` or `NULLS LAST`. This sequence is the SOQL clause order.

```
SELECT Id, Name FROM Account WHERE Industry='Tech' ORDER BY Name ASC NULLS LAST LIMIT 10 OFFSET 20
```